**Q: Is a keyless Console login its own special credential type in Claude Code, with separate rules?**

No. Signing in to Claude Code with a Claude Console account without an API key (v2.1.242 or later) stores the OAuth token from that sign-in as an Anthropic profile, and everything else about profiles applies to it. That includes:

- **Ranking:** it takes the same place as other Anthropic profiles when Claude Code weighs it against your other credentials.
- **Status display:** you get a `Profile` row in `/status`.
- **Feature availability:** what holds for profiles regarding features that need a claude.ai login holds for this sign-in as well.

The last point deserves attention, because the keyless sign-in also signs you out of any claude.ai login stored on the machine.